A row without a committed date belongs in neither the overdue tally nor the on-time tally of the claude-for-manufacturing plugin's Quality Register page. The page shows the words *no due date* for it and leaves it out of both. This is how the quality register record contract has the page treat a row whose `due_date` field, a date or null, is null.